The Fast Decision Tree in the Zoom plugin's Probe SDK runbook maps symptoms in a Zoom Probe SDK integration to likely causes. Its first entry covers the case of no media diagnostics, which points to permissions being denied or to an insecure context. Its second entry covers failing video diagnostics, which point to a mismatch between renderer and target or to an unsupported renderer type. The plugin is partner-built and kept in Anthropic's knowledge-work-plugins repository.